An "unsandboxed" prompt in Claude Code means Claude is asking to run a command outside the Bash sandbox, the set of operating system limits on its shell commands. Claude can make this request, for example, after a command fails. In the Manual permission mode you see the prompt, and in a terminal the word **unsandboxed** appears in its title. The request can also be approved with no prompt at all, by auto mode, by `bypassPermissions` mode, or by an allow rule that matches.